# Questions and Answers: Auto Mode Rules in the Claude Code CLI

**How do I see the classifier rules that ship with auto mode?**
Claude Code has built-in classifier rules for auto mode, and `claude auto-mode defaults` prints them as JSON.

**Does that output reflect my settings?**
It shows the built-in rules. To see those rules with your settings applied, run `claude auto-mode config`.

**Can I print only some of the rules?**
The `--label <prefix>` option keeps only the rules whose label starts with the prefix, and the match ignores case. The command below requires Claude Code v2.1.208 or later:

```bash
claude auto-mode defaults --label 'Git Destructive'
```

**How do I undo my own auto mode configuration?**
On Claude Code v2.1.212 or later, `claude auto-mode reset` restores the default configuration by removing the `autoMode` section from your user settings file. It asks for confirmation before writing, and `-y` or `--yes` skips the prompt:

```bash
claude auto-mode reset --yes
```

**Why do some rules survive the reset?**
The reset edits the user settings file. Rules that come from managed settings or from the `--settings` flag still apply afterward.

**Does `--settings` exist for background work too?**
`claude agents`, which opens the agent view used to monitor and dispatch parallel background sessions, accepts `--settings`, `--add-dir`, `--plugin-dir`, and `--mcp-config` like the top-level `claude` command. Defaults for dispatched sessions are set there with `--permission-mode`, `--model`, `--effort`, or `--agent`.